# Troubleshooting gateway SSO in Claude Desktop on 3P

These entries cover child attributes of `inferenceGatewayOidc`, the Claude Desktop on 3P object (since 1.6889.0; deprecated but still working) that configures an external identity provider (IdP) for gateway sign-in.

**The app rejects the sign-in callback because of its referrer.** The authorization URL's host is accepted as the referrer of the callback. Open the app log, which names the rejected host, and add that hostname to `additionalRedirectReferrerHosts`, a space-separated string of extra accepted hosts.

**The redirect URI registered at the IdP uses `localhost`.** Set `redirectHost` to `localhost`. The only other value is `127.0.0.1`, and `localhost` is appropriate only when the registered URI specifies it.

**The authorization server refuses `offline_access` as an unknown scope.** In access-token mode (`bearerTokenType` set to `access_token`), `appendOfflineAccess` is `true` by default and adds that scope to obtain a refresh token for silent refresh. Set it to `false`, then put the server's own refresh-token scope in `scopes`. This rejection is the only reason to turn it off.

**AD FS does not match the `resource` value.** The value must be one of the relying-party trust's identifiers. Anything without a scheme goes out as `https://<value>`, so a bare name or GUID fails to match. Add an `https://…` or `urn:…` identifier to the trust and enter it. Users must sign in again after the change.

**The OS broker is missing or reports a fault.** With the `broker` flow of `inferenceGatewayOidcAuthFlow`, the boolean `browserFallback` lets sign-in continue in the system browser. Register the redirect URIs of both flows and leave `resource` unset. The app stores any refresh token that the IdP returns after a fallback. A Conditional Access policy that checks the device can still refuse the browser sign-in.